**Q: Why does my Claude Sonnet 5.5 agent keep going after the task is finished? At `xhigh` it reviewed its own work again and fixed things nearby that I never mentioned.**

That is how Claude Sonnet 5.5 can behave at the two highest effort levels, `xhigh` and `max`, where it is especially thorough. Once a task is complete, it can begin its own rounds of review and verification. If your harness (the agent framework around the model) provides subagents, it sometimes uses them for this. It can also fix related problems it spotted while working.

All of that consumes extra time and tokens. Run routine work at `high` effort or below, where the behavior is rare.